**Debugging a retried Managed Agents webhook: how can I tell when this particular attempt went out? The date in the JSON looks too early.**

The date you are seeing is `created_at`, and it records when the event itself occurred, such as the moment a session went idle. It doesn't describe the delivery, so on a retry it can be earlier than the request you are inspecting. The clock for the attempt is the `webhook-timestamp` header, which Claude Managed Agents sends on every delivery alongside `webhook-id` and `webhook-signature`. Log that header to see when each attempt was made. To group the attempts belonging to one event, use `webhook-id`, which stays the same across retries.